**Q: My understanding is that reusing an Instagram design for Facebook doesn't count as another Canva generation in the social-content-engine skill. Correct?**

That's correct, going by the skill's worked example in Anthropic's small-business plugin. A repurposed row reuses an earlier design and costs no generation. In the calendar for the sample HVAC company, Okonkwo Mechanical, the Jul 8 Instagram design is reused for Facebook at 1200×630.

Before moving on, Claude restates how the rows split between Canva, repurposes and text-only email, and asks the owner to lock the calendar:

```
Six rows go through Canva. One row is a repurpose of the Jul 8 design, so
it costs no generation. One row is text-only email. Good to lock this?
```